**Q: My reading is that the example deployment-orchestrator agent rolls services out in stages and looks at health between them, rather than deploying everything at once. Do I have that right?**

Yes. The Execution phase, third of the five phases that the deployment-orchestrator agent defines, works stage by stage. The agent, an example file in the sample `enterprise-devops` plugin from the plugin-structure skill of Anthropic's plugin-dev plugin, deploys services in dependency order and monitors health after each stage. It also validates metrics and logs, and it proceeds to the next stage on success. The dependencies between services are identified earlier, in the Planning phase, and Execution is followed by a Verification phase that confirms deployment success.